**Comparing three Zoom Phone paths: two directories and device line keys**

Some tags in the Zoom Phone API put several operations on a single path and let the HTTP method select the action. The Dial by Name Directory tag and the Device Line Keys tag both work this way, as listed in `skills/rest-api/references/phone.md` of the Zoom plugin in Anthropic's knowledge-work-plugins repository.

The Dial by Name Directory tag has six operations on two paths. One path is `/phone/dial_by_name_directory/extensions`. The other, for the directory of a site, is `/phone/sites/{siteId}/dial_by_name_directory/extensions`. Both accept the same three methods, and the operation IDs of the site version add the suffix `BySite`.

| Action | Method | Directory | Directory of a site |
|---|---|---|---|
| List users | GET | `ListUsersFromDirectory` | `ListUsersFromDirectoryBySite` |
| Add users | POST | `AddUsersToDirectory` | `AddUsersToDirectoryBySite` |
| Delete users | DELETE | `DeleteUsersFromDirectory` | `DeleteUsersFromDirectoryBySite` |

Device Line Keys is smaller, with two operations on the one path `/phone/devices/{deviceId}/line_keys`. A GET returns the device's line keys information (`listDeviceLineKeySetting`). A PATCH updates device line key positions in a batch (`batchUpdateDeviceLineKeySetting`).

The methods differ between the two tags. The directory paths list GET, POST and DELETE but no PATCH, whereas the Device Line Keys tag lists GET and PATCH but neither POST nor DELETE. The path parameters differ too: the first directory path takes none, the site directory path takes `siteId`, and the line keys path takes `deviceId`.